HTTP 401 with the text "Invalid signature" is what the Zoom plugin's meeting dashboard example (`anthropics/knowledge-work-plugins`) sends when a webhook's `x-zm-signature` header differs from the expected value. That value is `v0=` followed by an HMAC-SHA256 hex digest keyed with `ZOOM_WEBHOOK_SECRET`. The signed message has three colon-separated parts: `v0`, the `x-zm-request-timestamp` header, and the request body passed through `JSON.stringify`. The comparison is made in the function `verifyWebhook`.

```javascript
const payload = `v0:${timestamp}:${JSON.stringify(req.body)}`;
const expected = `v0=${crypto
  .createHmac('sha256', process.env.ZOOM_WEBHOOK_SECRET)
  .update(payload)
  .digest('hex')}`;
```

```javascript
if (!verifyWebhook(req)) {
  return res.status(401).send('Invalid signature');
}
```